The `status` skill of Anthropic's legal-clinic plugin (claude-for-legal repository) drafts case updates, but it states that it does not decide what to tell the client. The limit applies especially to bad news and to weaknesses in the case. According to the skill, the student and the professor should have that conversation first, and the student then has it with the client. Its reasoning is put in one line: "Status updates are status, not strategic advice."